The `refusal` stop reason can end a threshold compaction pause in the Claude Messages API. With `pause_after_compaction` enabled on the beta `compact_20260112` edit, safeguards may block the summary of older context. The API still pauses, the `compaction` block has no summary content, and the original messages must be kept when continuing. `stop_details` gives the policy category, if there is one. Java and PHP call that field `stopDetails`, while C# and Go call it `StopDetails`.